# How to set up the Blackbaud connector for Claude

The Blackbaud connector links Claude to Raiser's Edge NXT. It depends on Claude's ability to use remote connectors, and once it is in place it fetches current, real-time information straight from Raiser's Edge NXT. Setup has separate steps for three roles: the Blackbaud marketplace admin, the organization owner in Claude and the individual user. Follow the list for your role.

## If you are a Blackbaud marketplace admin

1. Go to the Claude for Blackbaud app in the Blackbaud Marketplace.
2. Connect the app to your Blackbaud environment.
3. Approve the scopes for constituent and event data access. Constituents are the donor records held in Raiser's Edge NXT.

## If you are an organization owner in Claude

1. Open the connectors directory.
2. Search for Blackbaud and open its page.
3. Select "Connect for your team" or "Add for your team".
4. Follow any prompts to finish.

## If you are an individual user

1. Log in to Claude with your enterprise account.
2. Open the connectors directory.
3. Search for Blackbaud, open its page and connect it to Claude.
4. Sign in with your Blackbaud ID and grant permissions.
5. Check the status. The Blackbaud connector shows as "Connected" when setup is complete.

The work happens in two places. The marketplace admin acts in the Blackbaud Marketplace, while the organization owner and the individual user both start from the connectors directory in Claude.